# Code review: SPIRE configuration for Claude API access

**Change under review:** SPIRE Server and OIDC Discovery Provider settings, so that workloads can exchange JWT-SVIDs (signed tokens carrying a SPIFFE ID) through Anthropic's Workload Identity Federation. The federation issuer, meaning Anthropic's record of the token issuer, keeps its default maximum token lifetime.

```text server.conf
server {
    trust_domain         = "prod.example.com"
    jwt_issuer           = "https://oidc-discovery.prod.example.com"
    default_jwt_svid_ttl = "2h"
}
```

```text oidc-discovery-provider.conf
domains = ["oidc-discovery.prod.example.com"]

server_api {
    address = "unix:///run/spire/sockets/private/api.sock"
}
```

**Blocking: the token lifetime is too long.** The issuer's maximum defaults to 1 hour, and Anthropic's token-exchange endpoint refuses any identity token whose lifetime goes over it. A two-hour JWT-SVID will be rejected. The check covers all SPIFFE implementations, so it is not a SPIRE quirk. Please also look through the registration entries, since a lifetime override on an entry has to respect the same ceiling. Suggested fix:

```text
    default_jwt_svid_ttl = "5m"
```

**Follow-up: plan for rotation.** Five minutes is SPIRE's built-in default, and tokens that short need continuous renewal. Running spiffe-helper, which refetches the token into a file before it expires, handles that.

**Question: what terminates TLS?** The provider serves its discovery document and JWKS (the signing key set) over HTTPS. If a load balancer in front terminates TLS, this file is fine. Otherwise, turn on the built-in ACME support:

```text
acme {
    email        = "platform@example.com"
    tos_accepted = true
}
```

**Approved as written:** `jwt_issuer` points at the provider's public URL, and the same hostname is under `domains`.